Dana in finance operations picks last month on the usage dashboard for the company's automated pull request reviewer, and the spending card shows no amount. She suspects a bug and starts drafting a support ticket.

Nothing is broken. On the Claude Code Review analytics dashboard at claude.ai/analytics/code-review, the **Code Review cost** card reports Code Review spend so far this month, and it displays an amount only when the current month is selected. With last month chosen, no amount appears. Dana can select the current month to see the month-to-date figure.

For last month's close, the card is the wrong tool. Cost figures in analytics can differ from the invoice, and the Anthropic bill is the place to find invoice-accurate Code Review spend.